Replaying a representative sample of real requests against the Claude API, or running the project's eval where one exists, yields fresh token counts. Output, cache reads, cache writes and regular input are summed per task and priced at their own rates, exactly as logged `usage` objects would be. The calls are billed, so token estimates and live pricing give an expected cost that the user approves first. In the `/claude-api cost-optimize` workflow this measurement is the paid baseline run.